Seven tools make up the set available to Claude for working with contracts through Juro. Two have upload in their names: `request-upload-url` and `upload-document-version`. The other five are `create-contract`, `download-document`, `fetch`, `graphql-search` and `update-smartfields`. All seven belong to Juro's MCP server and are named on its Claude marketplace listing, Juro contracts.